**Q: On our offline machines, a failed plugin marketplace refresh makes Claude Code try cloning again, and that fails too. Can it keep the copy it already has?**

Set `CLAUDE_CODE_PLUGIN_KEEP_MARKETPLACE_ON_FAILURE` to `1`. When a marketplace refresh can't reach the remote or can't authenticate to it, Claude Code then skips the re-clone attempt and keeps using the existing marketplace checkout, the local copy already on disk.

```json
{
  "env": {
    "CLAUDE_CODE_PLUGIN_KEEP_MARKETPLACE_ON_FAILURE": "1"
  }
}
```

Placed in `settings.json` like this, the variable takes effect no matter how `claude` was launched. It is useful in offline or airgapped environments, where re-cloning would fail the same way that the refresh did.